The `/claude-api latency-optimize` workflow, which looks for ways to shorten the wait in a Claude API application, finishes with a question for the user. Once the measurements are in, it presents the numbers and asks which result to apply. The choice belongs to the user. If the question goes unanswered, the default is that nothing is applied.